`adspirer-analytics-agent` is the agent included in Adspirer Marketing Analytics, Adspirer's plugin in the Claude marketplace. It coordinates read-only marketing-analytics reporting, attribution and funnel diagnosis across ad platforms and web analytics, using the plugin's Analytics skills to do so. It is meant for multi-step read-only analysis.